**Four mistaken beliefs about Claude message batches in Java**

A message batch is a group of Messages API requests that the Claude Message Batches API processes asynchronously. Java developers who are new to it can arrive with the following assumptions.

*"A batch always takes a full day."* Twenty-four hours is the maximum. Most batches submitted to `POST /v1/messages/batches` complete within 1 hour, and all of them are charged at 50% of standard prices.

*"If the SDK builder has a method, the batch allows the setting."* Four settings are ruled out for a request inside a batch: `stream`, `speed`, `fallbacks` and `max_tokens: 0`. The restriction applies whether or not the Java builder shows a matching method.

*"The processing status is an enum, so `==` works."* In the Java SDK, `processingStatus()` returns a class and not a Java enum, so the comparison needs `equals`. A batch is finished when its status is `MessageBatch.ProcessingStatus.ENDED`. The loop below, where `client` is the SDK client and `batch` is the submitted `MessageBatch`, sleeps 60 seconds between checks.

```java
while (!batch.processingStatus().equals(MessageBatch.ProcessingStatus.ENDED)) {
    Thread.sleep(60_000);
    batch = client.messages().batches().retrieve(batch.id());
}
```

*"The tenth result belongs to the tenth request."* Results arrive in any order. Every request is given an ID with `.customId(...)` on `BatchCreateParams.Request.builder()`, and the matching result returns that ID from `response.customId()`. A program that summarizes meeting notes, for example, would use the meeting's own identifier as the custom ID and file each summary under that value.